LZ Virtual Mail, which brings LegalZoom Virtual Mail into Claude, lets users track shipments and available check-forwarding activity. Its Claude Marketplace listing names two tools on these subjects: `get_shipment_by_mail_item` and `get_check_deposit_by_mail_item`. A LegalZoom Virtual Mail account is required, and the listing notes that some features depend on the user's account, plan, verification status and the actions available for each mail item.